While tidying up test records, a developer at a translation service deleted a publisher's user profile and created a fresh one. The publisher's storage bucket had already been registered, and now its activation is refused.

For a platform that offers Enterprise Frontier Safeguards (EFS) to its customers on Claude Platform, a refused activation after deleting the customer's user profile is fixed by replacing the registration. The developer first deletes the bucket's registration. Next, the developer registers the publisher's bucket again, using the publisher's current user profile and a new bucket name.

One step remains on the customer's side. The developer takes the new file and commands from **Finish setup** and gives them to the publisher.